During a slow afternoon, site reliability engineer Yusuf pulls request metrics into Claude Code from a connected monitoring tool. The results are rows of numbers, and he would spot a trend faster in a picture.

Claude Code can now show him one through easel, a new built-in mod. Easel brings two abilities. Yusuf can ask Claude Code for a chart, for instance by requesting a chart of the figures he is examining. He can also see charts under metrics results from MCP servers, which are servers that connect tools and data to Claude through the Model Context Protocol. Because his monitoring tool is connected as an MCP server, its metrics results are the kind that charts can appear beneath. Both the charts he requests and the charts under MCP metrics results come through easel, which is built into Claude Code.